**Finding out which email Okta sends to Claude at provisioning and at login**

To see what Okta asserts when someone signs in to Claude, go to Applications → [Claude App] → Sign On, then either SAML Settings → Edit → Attribute Statements or, for OIDC, the Claims section of OpenID Connect ID Token. To see what SCIM provisioning sends, switch to Provisioning → To App → Attribute Mappings, where the email or `userName` row shows the Okta expression under Value. When these reference different fields in an Enterprise plan or Console organization, the diagnosis is an Okta SSO/SCIM email mismatch.